**Is `/v1/environments` included in the retention and HIPAA status for dreams, or is that only about sessions?**

It's included. Dreams are the research-preview jobs in Claude Managed Agents that turn a memory store and past transcripts into a curated new store, and their data handling status names three applicable endpoints: `/v1/agents`, `/v1/sessions` and `/v1/environments`. The status has two parts. For HIPAA it is not eligible, which holds across all Managed Agents sub-features. For zero data retention (ZDR) it is also not eligible, except for self-hosted Managed Agents under Legacy ZDR. Sessions get a specific note as well: they are stateful resources, and their transcripts persist until you delete them.